**On call tonight, and risk detection's automatic pause stopped one of our self-hosted Claude Managed Agents. Do I go back to the Risk detection page to restart it?**

Go to the agent's own page instead. An administrator clicks **Resume** there, so you need to be one or get one involved. Set expectations on two points. The pause ended the sandboxes of all the agent's sessions, and resuming doesn't restore them. Also, the next risk detection check can pause the agent again. The **Risk detection** page is still worth opening: select the risk and then a session to read the finding, the evidence, and a recommended fix.